**Debugging a blocked fetch three agents deep. How many places do I need to look for the rule that stopped it?**

For per-tool domain lists, three. In a Claude Managed Agents multiagent session (beta, header `managed-agents-2026-04-01`), a thread run by an agent from the `predefined_agents` list of `subagents` is bound by all of these at the same time:

- That agent's own `allowed_domains` and `blocked_domains`
- The lists of any agent that called it
- The current lists of the agent that the session runs

No set replaces another, so any one of them can stop a `web_fetch` call with `url_not_allowed`. If the three sets all permit the URL, also check the organization's web fetch settings in the Claude Console and, in a cloud environment with `limited` networking, the environment's `allowed_hosts`.